**Q: Where did the people behind Assembled get their background in customer support? Someone told me there's a Stripe connection.**

There is. Anthropic's case study of Assembled, the support operations platform that uses Claude, says its founders met the challenge of delivering personalized, high-quality service at massive scale firsthand while building support systems at Stripe. Co-founder John Wang recalled: "In the early days of Stripe, Patrick & John [Collison] would have people over to their apartment to do support tickets on rotation." Wang added that support is often perceived as a cost center, yet "every great company starts with this type of customer obsession." Stripe also appears among Assembled's customers in the case study.